Inference hooks automatic recovery, the background testing that can reset a tripped circuit breaker in Claude Enterprise, has one precondition: the settings must be exactly as they were when the breaker tripped. Any edit to an Inference hooks setting ends the recovery checks, and rotating the signing secret counts as an edit. After such a change the breaker no longer resets by itself. Fix the AI security server, then turn **Enforce verdicts** back on to restore enforcement.